**Q: Which citations get the plain `[verify]` tag in the aia-generation skill?**

In `aia-generation`, the AI impact assessment skill in the `ai-governance-legal` plugin of Anthropic's claude-for-legal repository, `[verify]` marks citations from model knowledge that are real but should be checked. The skill lists what belongs there:

- specific delegated or implementing acts
- regulator guidance
- NYC DCWP rules
- Colorado AI Act provisions
- harmonized standards
- effective dates
- EEOC guidance
- anything post-2023

It is the middle of three tiers. Stable, well-known references are tagged `[settled]`, and pinpoint citations, such as article numbers or subsections, are tagged `[verify-pinpoint]`.